**Span deliveries from the Claude API began failing right after our vendor revoked last month's ingest key. Our rotation job authenticates with an API key. Related?**

Probably. A telemetry destination stores your observability platform's credentials in its request headers. If the Claude API refuses the key that your job authenticates with, the update doesn't happen and the destination keeps the old credentials. Deliveries then fail once the observability platform revokes them, which matches your timing.

Refusal is the expected result: the Claude API always rejects a Console Admin API key for destination changes, and by default it rejects other API keys too. Change the job to send an `org:admin` token for a service account with the admin role, then update the destination's headers with the current ingest key.